Years of accumulated code for realtime data crunching, in which a small change in one part might have unexpected effects elsewhere, made up the hardest internal problem on which a marketing data company first tested Claude. That very custom monolith belongs to Supermetrics. Its CTO, Duleepa Wijayawardhana, reported that Claude reasons over the sprawling code base and can be used against it "with a fair amount of accuracy." The models Supermetrics had access to when Anthropic profiled it were Claude Sonnet 5 and Opus 5.